`<owner>/<repo>` is a placeholder that can appear in the install line suggested by the README `Advice` block of Claude Code's `claude plugin validate` (v2.1.295 or later). After validating a plugin's own directory, validate the marketplace's directory instead if the marketplace lists the plugin from a directory inside its own. If it lists the plugin from elsewhere, such as a GitHub repository, fill in the value yourself. For a marketplace directory, Claude Code takes the source from the `origin` remote of the `.git` directory at its top; when that remote is unusable, for instance missing, replace the placeholder manually.